**The `jwt-bearer` grant type in Claude API federation**

`urn:ietf:params:oauth:grant-type:jwt-bearer` is the `grant_type` of a Workload Identity Federation token exchange with the Claude API. The request is a JSON POST that carries the workload's JWT as `assertion`, along with the federation rule, organization (a UUID), service account and workspace IDs. Success returns an `access_token` starting with `sk-ant-oat01-` and `expires_in` in seconds.

```bash
curl -sS https://api.anthropic.com/v1/oauth/token \
  -H "content-type: application/json" \
  -d @- <<JSON
{
  "grant_type": "urn:ietf:params:oauth:grant-type:jwt-bearer",
  "assertion": "$JWT",
  "federation_rule_id": "fdrl_...",
  "organization_id": "00000000-0000-0000-0000-000000000000",
  "service_account_id": "svac_...",
  "workspace_id": "wrkspc_..."
}
JSON
```